Windsor.ai for Search Ads, a Claude marketplace plugin, includes five skills, four slash commands and one agent. The skills are `google-ads`, `microsoft-ads`, `search-ads-get-started`, `search-ads-insights` and `search-ads-manage`. The slash commands are `/campaign-report`, `/pacing`, `/search-terms` and `/wasted-spend`. The agent is `search-ads-analyst`. Together they serve reporting on and managing search ads from Claude through Windsor.ai.